**A report was dropped, but its Claude batch is still running**

Imagine a Rust service that queued a set of summaries through Claude's Message Batches API, and the report they were meant for has since been scrapped. Because a batch can take up to 24 hours, the service may want to stop it instead of waiting. It needs the batch's id and the handle from `client.messages().batches()`. The Anthropic Rust SDK method for the job is `cancel`:

```rust
batches.cancel(&batch.id).await?;
```